An agent for self-hosted Claude Managed Agents can be described in a single Markdown file. The following definition names the agent `Quickstart agent`, selects the model `claude-opus-5-6` and lists `agent_toolset_20260401` as a tool, all in YAML front matter above a one-line body:

```markdown
---
name: Quickstart agent
model: claude-opus-5-6
tools:
  - type: agent_toolset_20260401
---

You are a helpful assistant.
```

Stored as `quickstart-agent.md`, it becomes an agent on the server when you run the `ant` CLI command `ant apply --yes quickstart-agent.md`.